**Is there one place in Claude Code's settings that controls git worktrees?**

I keep seeing worktrees appear when I run `--worktree` or spin up subagents. Where do I configure them?

Yes, the `worktree` key in Claude Code's settings.json. It governs how Claude Code creates and manages git worktrees (separate checkouts of one repository) in four situations: the `--worktree` flag, the `EnterWorktree` tool, isolated subagents, and background sessions.

The value is an object, and it accepts five sub-keys: `baseRef`, `symlinkDirectories`, `sparsePaths`, `bgIsolation`, and `location`. Nothing is set out of the box, since `worktree` is unset by default. Note that `location` is read only by the desktop app, so it has no effect on those four situations.